**The built-in Microsoft 365 connector: write tools in Code**

The built-in Microsoft 365 connector asked less often in Code after Claude Desktop v20.12914.0 (2026-12-31), in third-party (3P) deployments. Most tools that write, such as those that share or delete files, no longer asked in the Bypass permissions mode, or in Auto mode if Claude's safety check passed. Sending mail, Teams posts, and calendar changes still asked. Administrators could keep Claude asking by setting the tools to `ask` in `toolPolicy`.